**I've seen the `agent` field on Claude Managed Agents sessions written as a bare string and also as an object. Same thing, different style?**

They behave differently. In Claude Managed Agents (beta), `POST /v1/sessions`, or `sessions.create()` in the SDK, is called on every run, and its `agent` field points to an agent you created earlier. The form you choose decides which version of that agent's config the session uses.

The string shorthand takes the latest version:

```
agent: "agent_abc123"
```

The object form pins the version you name:

```
agent: {type: "agent", id, version}
```

Here `id` and `version` identify the agent and the version you want, such as the `agent.id` and `agent.version` you stored after creation. Use the string when new runs should follow agent updates, and the object when a run needs one specific version.